**Q: I'm new to this. Is "Cooking with Claude" just a set of written tutorials?**

No, it's a series of live sessions from Anthropic. The library of guides and runnable examples is Claude Cookbook, which is free and open, and Cooking with Claude is built on top of it. In each live session, the authors of a build walk viewers through it and answer questions in real time. One example is "Cooking with Claude: Building an SRE Incident Response Agent," presented by Gagan Bhat of Anthropic's Applied AI team, which builds an incident response agent with Claude Managed Agents and is available on demand.